Priya is a developer at a small tutoring company, and she has been asked to connect the company's booking software to Zoom. She has not worked with Zoom's developer tools before, and she wants help that covers the job from the first design sketch through to fixing whatever breaks.

The Zoom Plugin fits that need. It is a Claude plugin for planning, building, and debugging Zoom integrations, so it addresses each stage of Priya's work. Its scope spans REST APIs, SDKs, webhooks, bots, and MCP workflows, so whichever of these her integration ends up using, it falls within what the plugin covers.

Priya can find the Zoom Plugin in the Claude plugin marketplace at claude.com/marketplace/plugins/zoom-plugin, where its listing describes it and offers an install option.